Accuracy does not need to rise during a loop aimed at lowering the cost of a Claude-powered app; it only has to avoid dropping by more than noise. The same holds for any metric that the eval records other than the one being optimized, and such metrics are called guardrails. Meanwhile cost becomes what the analyzer looks at in every round (the primary target) and the metric used to state when to stop. All three assignments come from one decision in `/claude-api hillclimb`: the goal.